**Q: Which wins in Claude Code: `managed-settings.json`, a plist or registry policy, or what the Claude apps gateway sends? I always thought the file was the top.**

The file ranks lowest of the three. A managed-preferences plist on macOS or an HKLM policy on Windows outranks `managed-settings.json`, and the Claude apps gateway's own remote managed settings outrank both. The order matters for `parentSettingsBehavior`, the opt-in that lets Claude Code merge settings passed by an app such as Claude Desktop, because Claude Code reads that key only from the selected source. On machines that sign in to the gateway, also set `parentSettingsBehavior` in the gateway policy's `cli` or `code` block.